**Q: Which key holds the task ID in a `TaskUpdate` call? Python Agent SDK.**

Check three names in order rather than relying on one. A robust tracker tries `taskId`, then `id`, then `task_id` in the `ToolUseBlock`'s input, and ignores the call if none is set:

```python
if block.name == "TaskUpdate":
    task_id = (
        block.input.get("taskId")
        or block.input.get("id")
        or block.input.get("task_id")
    )
    if not task_id:
        return
```

`TaskUpdate` is the task-tracking tool Claude calls to change an existing todo, for example to set it `in_progress`, `completed` or `deleted`. Use the resulting `task_id` to look up the task you stored when its `TaskCreate` result arrived. These calls appear only when the session has the Task tools.